Popcorn, the Claude marketplace plugin that links a phone number to Claude, lists nine tools for reviewing calls. Five are listing tools: `list_calls`, `list_agent_calls`, `list_missed_calls`, `list_screened_calls` and `list_follow_ups`. The other four are `search_calls`, `get_call_details`, `get_transcript` and `mark_call_read`. Popcorn's listing says a user can ask Claude what a caller said or find a detail in a transcript.